The live progress pane in the code-modernization plugin for Claude Code gets a module's test results from the reports that module left behind. It accepts JUnit XML in the usual places, Visual Studio `.trx` files, or `.modernize/test-report.json`. Where a test runner leaves no report, the pane uses a test command that was run in the module's directory during the session. Such commands include Maven, Gradle, pytest, Jest, dotnet, go, cargo, rspec, phpunit and more.